A healthy business may seem to be green all the time, because the default red, yellow and green cutoffs are conservative starting points. The remedy is to review them after 4 weeks of use and tighten them to the levels at which the owner really wants to take action. That guidance comes under "When to tune" in the thresholds file of the business-pulse skill, part of Anthropic's Small Business plugin.